Charm Industrial has integrated Claude into Slack to support its field operations. Anthropic's case study on the carbon removal company says the integration gives field operators instant access to operational knowledge. Workers can query safety protocols, maintenance procedures and technical specifications directly where they work.